**Repeating the same reserve review every quarter**

A quarterly reserve review runs through an identical loop each cycle, so its steps are worth keeping for the following quarter and for the other lines. Claude Academy's reserve review workflow recommends getting the review working on a single segment first. At that point the user can ask Claude to save the review as a skill, which carries those steps forward to all lines next quarter.